**`tool_reference` blocks rule out the async pattern**

`tool_reference` blocks are the one exception to a simple rule on the Claude API: running results and late results, the two kinds of result that async tools add, accept the same `content` as any `tool_result` block. Neither kind can contain these blocks. A call whose result includes them has to wait until the tool has finished and then receive one final result, sent as the call's first result.